Three libraries have approved paying for Claude in a book-cataloging tool, yet the vendor's own bill hasn't shrunk. Its requests identify the library but never say who pays.

In Linked billing (beta, on the Claude API), naming a customer doesn't charge them. A customer-paid request, sent as the vendor's operator service account, needs three things:

- the `anthropic-user-profile-id` header, naming the user profile that holds this customer's connection (the link created by their approval)
- the `user-profiles-billing-2026-10-01` beta header
- `billing_policy` in the request body, set to:

```json
{"type": "billing_policy", "bill_to": "user_profile"}
```

With all three present, the Claude API either charges the library or refuses the request. It never falls back to charging the vendor. Check the profile ID every time, because naming another linked library's profile bills that library's organization without any error.